# Troubleshooting: a Claude Tag session link opens a not-found page

**Symptom.** Claude Tag, which is Claude working in Slack channels and direct messages, posts a link to one of its sessions on claude.ai. The "open the session" link in a routine's completion message is one example. You follow the link, and claude.ai shows a not-found page.

**Cause.** When Claude runs a session from a Slack channel, the session belongs to Claude's own identity, not to the person who made the request. claude.ai therefore applies two tests before showing it. Your account has to be in the Claude organization paired with the Slack workspace, and you have to be someone who could see the conversation in Slack. Failing either test produces the not-found page. You don't get a permission error.

The second test depends on the type of channel:

- **Public channel:** any member of the workspace can open the session.
- **Private channel:** only the channel's members and the person who started the session can open it.

**Fix.**

1. Sign in to claude.ai with the account that belongs to the organization paired with your workspace.
2. Compare your Claude email with your Slack email. claude.ai looks for your Slack identity through a connected Slack account first, and falls back to the email address on your Claude account. If the two addresses differ, connect your Slack account: send `@Claude` a direct message and it prompts you.
3. If the session came from a private channel that you aren't in, ask to be added to that channel.